# Code review: a Python summary of lost access from the Claude Compliance API

The function below labels entries from the `data` array of `GET /v1/compliance/activities`.

```python
def describe(a):
    t = a["type"]
    if t == "rbac_role_permission_removed":
        return f"role {a['role_id']} had {a['action']} and lost it"
    if t in ("rbac_role_unassigned", "role_assignment_revoked"):
        return f"{a['principal_id']} lost {a['role_id']}"
    if t == "rbac_role_updated":
        return f"role {a['role_name']} edited"
```

**Comment 1: the first message overstates.** A removal request on an RBAC (role-based access control) custom role logs one activity for every permission it names, including those the role never had or had already lost. That keeps the audit record complete after a retry, but "had and lost" may be false. The message should also print `resource_type` and `resource_id`, which say what the `action` applied to.

**Comment 2: two shapes are merged.** Only `rbac_role_unassigned`, an admin unassigning a custom role from a principal, carries `principal_id`, `principal_type` and `role_id`. A `role_assignment_revoked` entry concerns a role on a resource, such as "plugin:viewer" on a "plugin". Like `role_assignment_granted`, it uses `role`, `resource_type`, `resource_id`, `target_type`, `target_id` and `target_email`, all optional and nullable.

**Comment 3: `role_name` does not exist here.** An `rbac_role_updated` entry identifies the role an admin changed by its tagged ID in `role_id`.

```python
def describe(a):
    t = a.get("type")
    if t == "rbac_role_permission_removed":
        return (f"removal requested: {a['action']} on {a['resource_type']} "
                f"{a['resource_id']} from role {a['role_id']}")
    if t == "rbac_role_unassigned":
        return f"{a['principal_type']} {a['principal_id']} lost role {a['role_id']}"
    if t == "role_assignment_revoked":
        return (f"{a.get('target_type')} {a.get('target_id')} lost {a.get('role')} "
                f"on {a.get('resource_type')} {a.get('resource_id')}")
    if t == "rbac_role_updated":
        return f"role {a['role_id']} updated"
```